A data engineer is writing a loader for extracted clinical records and needs to know which keys to expect and which part of the pipeline sets each one.

The output contract of the clinical-note-extract skill, from the healthcare plugin in Anthropic's anthropics/healthcare repository, splits them in two. The worker that reads a note emits, per field, only what it read:

```
{value, span, location, presence?, temporality?, experiencer?, null_reason?, unit?}
```

Keys marked with `?` are optional. Validation then attaches `span_verified`, which records whether the cited span appears verbatim in the note, plus whatever the field's `check` produced. A terminology check adds `code`, `code_status` and `display`, while a range check adds `range_flag`, and other kinds add their own results. Her loader should therefore expect the check keys to differ from field to field.